The Binder Gauntlet design brief, the main prompt for Anthropic's de novo miniprotein binder skill, asks Claude to generate candidate backbones against the chosen site with at least two different generators and to design sequences onto them. The aim is a few hundred candidates of 50–120 residues. Each candidate is then refolded in complex with the target using two structure predictors. It is kept only if both predictors are confident about the interface and their refolded pose agrees with the design model.